"It says our agent did something risky, but what exactly, and how do we know?" The question comes from the administrator of an online bookstore, whose returns-handling agent on Claude Managed Agents has just been flagged. She needs a description, proof and a next step before she changes anything.

A finding from risk detection in Managed Agents supplies all three once she expands it:

- **What Claude found** describes the act.
- **From the transcript** shows the evidence.
- **What to do** recommends a fix.

She can compare the description under **What Claude found** with the evidence under **From the transcript** to judge whether the flag is right. If it holds up, **What to do** gives her the recommended fix to apply to the returns agent.